**Mobile app restriction (Claude organization setting)**

Mobile app restriction is a menu in Organization settings for Claude Team and Enterprise plans. It lets an organization's Owners control whether members reach that organization from the Claude mobile apps. An Owner can leave mobile app access open, restrict it, or block it by choosing one of the menu's options. Anthropic's Claude changelog lists the feature under the title "Control mobile app access for your organization" and files it under the Mobile surface and the IT and admins department.